"Introduction to Evals," a Claude Academy course, has learners build their own eval, a test on their own cases that gives a number to decide from. Doing so requires three things: a Claude Console account, an API key, and real inputs with expected answers. The course's code calls the Claude API, and the real inputs paired with expected answers are the learner's own material for the test.